During code review at a property management firm, Hannah notices that a junior colleague sets up the video meeting library again every time a tenant opens the "Talk to the office" screen. She wants to know how often that setup should happen and what it needs.

The app uses the Zoom Meeting SDK for React Native. The partner-built Zoom plugin for Claude, in the anthropics/knowledge-work-plugins repository, gives the answer in its recommended runtime flow: the initialization call, `initSDK`, runs once. It takes `jwtToken`, `domain` and logging options, and it comes second in the flow, after the app has wrapped its tree with `ZoomSDKProvider`.

Hannah asks her colleague to move `initSDK` out of the screen so that it runs a single time with those inputs. Before meeting actions, the screen checks `isInitialized()` instead.